A developer who wants no extra dependencies, or who needs tighter control, can build an MCP App by implementing the postMessage protocol by hand. An MCP App is an interactive HTML interface that a Model Context Protocol (MCP) server returns, and that protocol is how it exchanges messages with the host application. The optional piece that such a developer skips is a wrapper offered for convenience, the `App` class in `@modelcontextprotocol/ext-apps`.